You may want model calls from your self-hosted Claude Managed Agents server to carry your own identifier in `metadata.user_id` in place of `cma-server`, the label shared by every server. Setting `inference.metadata.user_id` does that. It has this effect only on calls that carry the field; calls to Amazon Bedrock and to Claude Models on Google Cloud (Google managed), for instance, never include it.